**Is there a way to trigger a sync of the calendar service for Zoom Rooms from code?**

There is: `PUT /rooms/calendar/services/{serviceId}/sync` starts the calendar service sync process, and its operation ID is `syncACalendarService`. It belongs to the Zoom Rooms Calendar tag of the Zoom API, as inventoried by the Zoom plugin for Claude.

Two other operations in that tag work on the services themselves. `GET /rooms/calendar/services` lists calendar services (`getCalendarServices`), and `DELETE /rooms/calendar/services/{serviceId}` deletes one (`deleteACalendarService`).

```
GET    /rooms/calendar/services
PUT    /rooms/calendar/services/{serviceId}/sync
DELETE /rooms/calendar/services/{serviceId}
```

Prefix each path with `https://api.zoom.us/v2`, and check Zoom's API Hub operation page for the exact scopes.